**`BetaIPAllowlistEnforcement`**

`BetaIPAllowlistEnforcement` appears in the Claude API's beta IP Allowlist reference under the heading Beta IP Allowlist Enforcement. The reference defines it as a choice between two types:

```
BetaIPAllowlistEnforcement = BetaIPAllowlistEnforcementEnabled or BetaIPAllowlistEnforcementDisabled
```

Each value is thus a `BetaIPAllowlistEnforcementEnabled` or a `BetaIPAllowlistEnforcementDisabled`. The allowlist in question is an organization's list of IP ranges, read and replaced through `/v1/organizations/ip_allowlist`.